**Choosing a way into Claude Code: a decision guide**

Claude Code, Anthropic's coding tool, can be reached through several kinds of account. The questions below sort out which credentials to use and what follows from the choice.

*Do you have a Claude plan?* A Claude Pro, Max, or Ultra plan gives access to Claude Code, and so does a Team or Enterprise plan. Download Claude Code and sign in with your Claude credentials.

*Do you have a Claude Console account instead?* That route works too. Download Claude Code and sign in with your Console credentials. Keep the billing in mind: used with a Console account, Claude Code consumes API tokens, and those tokens are charged at standard API pricing.

*Do you want to work in the Claude desktop app?* Anthropic lists five groups who can open Claude Code there: Pro, Max, Ultra, Team, and Enterprise users.

*Is response speed worth paying more for?* Fast mode is a high-speed configuration offered for select Claude models. It returns responses with lower latency and costs more per token. How you get it in Claude Code depends on how you pay:

- On a consumption-based plan, fast mode can be used as part of that plan.
- On a subscription plan, fast mode is used via usage credits.

Because fast mode covers only select models, check Anthropic's documentation for the supported models and their pricing before you rely on it.